Travelers tap an airport information kiosk about once a minute during the day, and each tap sends the terminal guide to the Claude API. Expecting the stored copy to vanish five minutes after it was first saved, the developer sketches a background job that rewrites it on a timer.

During those busy hours the job has nothing to do. With Claude prompt caching, which reuses a prompt prefix marked with `cache_control`, every read of an entry refreshes its timer at no additional cost. This holds for both lifetimes (TTLs), 5-minute and 1-hour. As long as requests share the prefix and start less than 5 minutes apart, the 5-minute entry stays warm indefinitely.

```json
"system": [
  {"type": "text", "text": "<terminal guide>", "cache_control": {"type": "ephemeral"}}
]
```

The gap is counted between request starts, so time spent generating a reply is part of it.